**Element Charts and the `/claim-chart` Skill**

An element chart breaks a legal claim into the parts that must be shown and sets evidence beside each part. The `/claim-chart` skill, part of the litigation-legal plugin in Anthropic's GitHub repository anthropics/claude-for-legal, builds such charts or reviews existing ones. It handles two kinds. A patent claim chart addresses infringement, invalidity, or review of another chart. A civil element chart covers any cause of action or defense. In both kinds every cell is pin-cited, meaning that it points to a specific place in the underlying material.

Lawyers use several names for this work, and the skill is meant to answer to them: claim chart, element chart, proof chart, infringement or invalidity contention, and element-by-element mapping. It also fits a plainer question, "what are we missing to prove [claim]".

The elements are mapped against a target, which can be an accused product, prior art, an evidence corpus, or a chart under review. What the mapping fails to fill matters most, because gap detection is the priority output. In civil mode it takes the form of a gap list, and in patent mode a needs-evidence list.

The skill leans toward flagging too many gaps rather than too few. It describes under-flagging as a one-way door: a complaint gets filed without plausibility on an element, a response to a motion for summary judgment (MSJ) gets served without evidence for a disputed element, or a case gets tried without proof of damages. Over-flagging is a two-way door, since the attorney clears flags in review. The default is biased toward the two-way door.